**Anti-pattern catalog: five helpers that invalidate Claude's preserved thinking**

Convenience functions are a place to look when Claude API requests fail the prefix check. That check runs whenever thinking blocks go back to a model with preserved thinking, such as Claude Fable 5.1 or Claude Opus 5.5. It compares the `system` prompt, `tools`, and messages ahead of each block with what was there when Claude wrote it.

**The Tidier** filters out thinking blocks whose text is empty before resending a turn. Skipping them causes failures. Return every assistant turn in the exact form the API produced, empty blocks included.

**The Clock** stamps today's date into the system prompt. After midnight the date differs, the existing thinking has a changed prefix and becomes invalid, and the following request can fail. Keep the prompt as first sent and give the new date in a message at the end.

**The Prompt Assembler** regenerates `system` from the current mode or from instruction files. Freeze `system`. Add your own instructions through a system message, which is a `role: "system"` entry in `messages`, and put new values in the newest turn. Don't apply this recipe to text that other people can edit, which needs different handling.

**The Tool Syncer** refreshes `tools` on each call, so tools appear, vanish, or get new wording, including when an MCP server connects partway through. Stop modifying `tools`, and use a system message to add or remove tools.

**The Squeezer** trims, collapses, or summarizes old turns and forwards the recent ones unchanged. The thinking in those recent turns now follows altered content. Either have the API write the summary or take the thinking out of the turns you keep.